A newsroom's headline-suggestion script, written in Python, crashes in a fresh container. The developer passed no location at all, assuming the client would pick a common AWS region by itself.

Claude Platform on AWS has no default region. The client, which is in beta and named `AnthropicAWS` in Python, needs a region for two jobs: signing requests with SigV4 (AWS Signature Version 4) and building the base URL. It fails with an error if it needs a region and can't find one. Passing the workspace's region or setting `AWS_REGION` fixes the crash:

```python
from anthropic import AnthropicAWS

client = AnthropicAWS(aws_region="us-west-2")
```

One setup avoids the requirement. With an API key and a base URL in the `ANTHROPIC_AWS_BASE_URL` environment variable, the client doesn't need a region. Both parts matter, since the key takes the place of SigV4 signing and the variable supplies the URL.